**Q: I assumed the GrowthBook Skills plugin for Claude could only create feature flags, and that targeting, rollouts and approvals had to be done somewhere else. Is that so?**

No, creation is only one of the jobs that its flag management skills do. The marketplace listing for GrowthBook Skills says these skills handle the complete flag lifecycle. They create flags with collision-safe key validation, and they toggle environments on or off. They also configure targeting rules and progressive rollouts with metric guardrails, and they manage draft revisions and approvals. At the end of the lifecycle, the same group of skills archives or deletes stale flags. The command for creating a new flag is `/growthbook:flag-create`.